**Rolling user activity up by group**

A developer is adding a dropdown to an internal dashboard so that department heads can choose how daily Claude activity for their people is grouped. She has to know which options the dropdown may offer.

In the Claude API's organization Analytics API, `AnalyticsUserActivity` is the object that holds per-user activity data for a given day. The dimension for grouping user activity is `AnalyticsUserGroupBy`, and it has a single value:

```
AnalyticsUserGroupBy = "rbac_group_id"
```

Her dropdown for user activity therefore needs only one grouping choice. She cannot reuse the option list from her skills view, because `AnalyticsSkillGroupBy` allows `"product"`, `"rbac_group_id"` or `"user_id"`. The list for chat projects differs too, as `AnalyticsProjectGroupBy` allows `"rbac_group_id"` or `"user_id"`. Of these values, `"rbac_group_id"` is the only one defined for user activity.